A developer holding an organization-scoped Claude API key and a `wrkspc_...` workspace ID has two values to place in a cURL command, and they do not share a header. Authentication is the key's role, so the key is sent as `x-api-key`. The ID, which a key scoped to the whole organization requires, gets a line of its own under `anthropic-workspace-id`. That second line is dropped when the command targets the Admin API, because Admin API requests refuse it.